**Which helper scripts must set their own proxy**

A script that needs a proxy has to configure one internally if Claude Desktop on 3P runs it as `inferenceCredentialHelper`, as `bootstrapHeadersHelper`, or as a helper in a `managedMcpServers` entry. These scripts get the app's environment with no proxy added. The kind that is handed a proxy gets it through `HTTPS_PROXY` and `HTTP_PROXY`, holding the app's proxy (pinned key or OS settings) for the marketplace's host: a plugin marketplace's `credentialHelper`.